# Review notes: a band mod that erased a teammate's drawing in Claude Code

**Context.** Two mods draw in the band above the Claude Code prompt through `ui.render` hooks. On a teammate's release older than v2.1.323, the mod under review runs first, and the second mod's drawing never appears.

**Comment 1: the returned tree omits `next(e)`.** Before v2.1.323, every mod contributed to one shared drawing in the band. An earlier mod whose tree lacked the result of `next(e)` replaced the drawing of a mod that ran after it. To keep later mods visible on those releases, include the result of `await next(e)` as one of the children of a `Box` in the tree.

**Comment 2: watch the props on the wrapper.** On those same releases the tree stayed valid only if the `Box` holding that result carried none of the following props, and the rule extended to any `Box` around it:

* Size: `width`, `height`, `minWidth`, `minHeight`
* Placement: `position`, `top`, `left`, `right`, `bottom`
* Other: `display`, `overflow`

An outer `Box` in this change sets `height`, so remove that prop.

**Comment 3: updating is an alternative.** The teammate can update Claude Code in place of waiting for this change. From v2.1.323, each mod that draws above the prompt has its own row. If the row is still missing after the update while another mod's row shows, the causes to check are different: the tree doesn't validate, the rows together exceed a limit, or another mod hides or draws over the row.